**Q: I'm new to agent teams in Claude Code. One of my teammates is heading the wrong way. Do I have to relay everything through the main session?**

No. Every teammate in an agent team (experimental, enabled with `CLAUDE_CODE_EXPERIMENTAL_AGENT_TEAMS=1`) is a full, independent Claude Code session, so you can redirect it, ask follow-ups, or add instructions yourself. How you reach it depends on the display mode.

In split-pane mode, where each teammate has its own pane, switch to that pane and interact with the session there.

In in-process mode, where all teammates run inside your main terminal, use the up and down arrow keys in the agent panel to select the teammate, press Enter to view its session, and type your message. This mode has two more keys: `x` stops the selected teammate, and Ctrl+T toggles the task list.